Startup trouble in a new pod of a Helm-deployed MCP tunnel for Claude Enterprise is logged in a particular container. Proxy errors generally go to the proxy's log, and any setting that you edit in response still has to be applied afterward. For errors that a new pod hits while starting on Helm, the container to read is the one named `check`.